**What does the owner see at the very end of the ticket-deflector refund example?**

A single line confirming three actions. The refund-request example for the ticket-deflector skill, part of Anthropic's Small Business plugin, closes by telling the business owner that the reply was sent, that the refund was issued, and that the note was logged in HubSpot. The refund item includes the amount and the PayPal transaction ID. With the example's made-up sample customer and order, the report reads:

> Reply sent to Sarah M. · Refund of USD 64.00 issued (PP-3847-XXXX) · HubSpot note logged.